**How to draft the investment thesis with the initiating-coverage template**

These steps follow the Equity Research Initiation Report Template in the initiating-coverage skill of Anthropic's anthropics/financial-services repository. They cover the thesis portion of pages 3-5, which the template assigns to Investment Thesis & Risks.

1. **Name the pillars.** A pillar is one titled argument in the thesis. The template lays out three, with the example titles "Large and Growing TAM" (total addressable market), "Differentiated Technology/Product" and "Strong Execution and Management". Add 2-3 more pillars as needed.
2. **Open each pillar with a key statistic** in its first sentence.
3. **Quantify the market opportunity** in paragraph one by giving the current market size, the growth drivers and the company's positioning.
4. **Explain why the company will capture share** in paragraph two, using its competitive advantages, its go-to-market strategy and any early traction or proof points.
5. **State the financial impact** in paragraph three, covering the revenue opportunity, the margin profile and the timeline.
6. **Embed the charts.** The TAM Growth Chart follows the first pillar and is a stacked area chart of market size evolution and the company's opportunity. The Competitive Positioning Matrix follows the second pillar and is a 2×2 chart of the company vs. competitors on key dimensions. The Margin Expansion Pathway comes after the remaining pillars and is a waterfall or line chart showing the path to margin improvement.
7. **Check the layout.** Text on pages 3-5 is interspersed with 2-3 charts. Each page should hold both text and graphics, and no page may be text only or charts only.

The repository's README states that its agents draft work product for review by a qualified professional and do not make investment recommendations.